Capturing the partial response opens the recovery procedure for an interrupted Claude Messages API stream. It means saving all content that was received successfully before the error. A continuation request built from that content follows, and the remainder of the response then streams from the point of interruption. The procedure works for text alone: `tool_use` blocks and `thinking` blocks cannot be partially recovered. A stream with structured outputs or strict tools is not resumed at all and is sent again.